The storage setting that carries an error determines the remedy when an Enterprise Frontier Safeguards (beta) workspace save refuses your Amazon S3 bucket on one particular check. For **Sealed Safety Data storage**, you restart **Connect storage** in the Claude Console with a fresh bucket name, its own key and its own roles. For **Safety Case and Transcript storage**, the matter goes to your Anthropic account team. This split applies when the sole failure starts with "Another organization's External Storage".